**Choosing a skill in the Unleash Feature Flags plugin**

The Unleash Feature Flags plugin for Claude Code ships with two skills, `featureops` and `migrate-gitlab-flags`, alongside a bundled Unleash MCP (Model Context Protocol) server. Both skills deal with feature flags, the switches that code is wrapped behind, but they handle different jobs. The table matches each job to its skill.

| Job | Skill |
|---|---|
| Deciding whether a code change needs a flag | `featureops` |
| Creating flags that follow consistent naming | `featureops` |
| Putting code behind a flag | `featureops` |
| Planning a progressive rollout | `featureops` |
| Cleaning up stale flags | `featureops` |
| Moving a codebase off GitLab Feature Flags | `migrate-gitlab-flags` |

**Choose `featureops` when the task is managing flags with Unleash.** It covers five activities, from the initial judgment about whether a change warrants a flag through creation, wrapping and rollout planning to the cleanup of stale flags.

**Choose `migrate-gitlab-flags` when the codebase uses GitLab Feature Flags and should move to Unleash.** This skill migrates the codebase to a modern Unleash v8 server, and taking an inventory of the flags and strategies is part of what it does.

One identifier helps in telling the cases apart. The description of `migrate-gitlab-flags` characterizes GitLab Feature Flags as the Unleash-compatible legacy API authenticated with `UNLEASH-INSTANCEID`. A codebase that uses that API is the starting point the migration skill was written for.